`on_failure` is a `HookMatcher` option that version 0.2.177 of the Claude Agent SDK for Python added to control what happens when a hook callback fails. The value `"block"` blocks the action if the callback raises, returns `None`, or returns a value the CLI rejects. The default, `"continue"`, treats a failure as no decision. The option requires a CLI version that supports it, and connecting to an older CLI with `on_failure="block"` raises `CLIConnectionError`.

```python
HookMatcher(
    # other matcher settings
    on_failure="block",
)
```